**Q: I assume Maieutic is a coding assistant that fixes students' bugs when they ask?**

It does close to the opposite. Maieutic, Paula Vásquez-Henríquez's project for the Built with Opus 4.7 hackathon, is an IDE designed to make students slow down at key moments. Before writing any code, students must describe in plain language what their program should do. Claude asks targeted clarifying questions and keeps the editor locked until that spec is detailed enough for a competent programmer to implement without guessing. Students then write Python with autocomplete off. A chat panel answers reference questions directly, but it responds to reasoning questions with counter-questions rather than fixes.